**Why a new key fails Verify**

The setup looked finished: a developer building a travel itinerary app created an encryption key in her cloud account, entered it on Claude Platform, and clicked **Verify**. The check failed. She had put nothing on the key that identified her Anthropic organization.

With customer-managed encryption keys (CMEK), your own key wraps the data keys that encrypt stored data, and that key must carry your Anthropic organization ID. The ID ties the key to your organization. Depending on the key management service (KMS), the ID goes in a key policy condition, a label, or a tag.

A key without the ID fails Anthropic's check at **Verify**, or at **Add** on Claude Enterprise. Her fix is to add the organization ID in the place her KMS uses and click **Verify** again. Claude Platform on AWS is an exception, because its key policy names the AWS account instead.